A volunteer who grades practice olympiad papers finds that asking "is this correct?" turns up little, while looking for one known kind of slip catches errors. He asks whether any tool for Claude checks proofs that way. The math-olympiad skill in Anthropic's claude-plugins-official repository does, through pattern-specific attacks.

Its verifiers, the agents that try to break a proof, do not pose the generic question. They ask whether the proof makes a particular numbered mistake, such as "the #40 mistake" or "the #4 mistake." The skill's stated principle is that specific beats generic. A 7-category refutation taxonomy gives each verifier a checklist to work through. The skill's 12 adversarial checks are kept in `references/verifier_patterns.md`, and ready-to-use verifier prompts are in `references/adversarial_prompts.md`.